The address `mcp.popt.in` is where the Poptin Email Campaigns connector connects. That connector is packaged with a pair of skills that divide email campaign work in Poptin between them: analysis goes to `analyze-poptin-email-campaigns`, while building and running campaigns goes to `manage-poptin-email-campaigns`. One connector and two skills together make up what is included in Email Campaigns & Newsletters - Poptin, a plugin in the Claude marketplace on claude.com.